Before each work session, Rafael disconnects every integration he doesn't expect to use. He has his issue tracker, database and monitoring dashboard hooked up to Claude Code, and he worries that together they crowd out room for his code.

MCP tool search makes this routine largely unnecessary. These integrations are Model Context Protocol (MCP) servers, and tool search defers their tool definitions until Claude needs them. At session start, only tool names and server instructions load, so adding more servers has minimal impact on the context window.

Tool search is enabled by default in Claude Code, so Rafael has nothing to turn on. There are exceptions. It isn't supported on Microsoft Foundry deployments hosted on Azure, where tools load upfront. Outside the desktop app's Code tab, setting `CLAUDE_CODE_DISABLE_EXPERIMENTAL_BETAS` keeps tool search off.